`guest_policy` is a setting of the Anthropic Terraform provider's `anthropic_beta_claude_tag_slack_workspace` resource that decides what Claude does in a channel while a Slack guest is in it. The provider's documentation warns about one stored value in particular: clearing a `guest_policy` of `restrict` can let Claude answer in the workspace's channels while a Slack guest is present. Terraform clears the setting when the resource's `settings` argument leaves it out.